One difference between a Claude API request from the Python or TypeScript SDK and one typed by hand is an extra header that those SDKs add when their credential is an OAuth or federation token. That difference gives a developer something to test after a raw call with an OAuth token is rejected with status 401: send the same header and retry.

```sh
-H "anthropic-beta: oauth-2025-04-20"
```

In full, the header is `anthropic-beta` with the value `oauth-2025-04-20`.